# Design note: "Restrict organization creation" and the side effects of an Entra ID email mismatch

**Context.** Claude Enterprise plans and Console organizations can provision seats from Microsoft Entra ID with SCIM. If SCIM and single sign-on (SSO) send different emails for the same person, Claude finds no matching provisioned account. Team plans are outside this note, since they lack SCIM provisioning and cannot hit this mismatch.

**The setting.** "Restrict organization creation," in the organization's Identity and access settings, decides what the unmatched person experiences.

| Organization creation | Result for the unmatched person |
|---|---|
| Restricted (recommended) | Sees "Account creation is blocked" and is blocked entirely |
| Not restricted | Bypasses the organization and creates or lands on a free personal account |

**Recommendation.** Enable the restriction. A blocked person then gets a clear error instead of a personal account. Where the restriction was off before a mismatch was fixed, rogue free personal Claude accounts may already exist, and Claude Support handles their removal.

**A separate leftover to plan for.** The accounts first provisioned with the incorrect email, known as ghost accounts, may stay in the organization after the mapping is corrected. They occupy seats that can never be used. Should they fill every contracted seat, new logins fail with an out-of-seats error even though the mapping is now right. Claude Support deprovisions ghost accounts, and once they are gone the affected people may need to be re-invited or re-provisioned under the corrected email.